A warehouse-robotics company is moving its operator chat, which streams answers from the Claude API, from Python to Go and Rust services. The engineers need to know what to catch when an answer fails partway through.

After a stream starts, the API has already sent HTTP 200, so it reports an error as an error event within the stream. Each SDK delivers every such event as one general type:

- Python: `APIStatusError`
- TypeScript: `APIError`
- C#: `AnthropicSseException`
- Java: `SseException`
- PHP: `APIStatusException`
- Go: `*anthropic.Error`
- Rust: `StreamError::Event`

The old Python code caught `anthropic.APIStatusError`, so the Go service handles `*anthropic.Error` and the Rust service handles `StreamError::Event`. Because all error events share a type, the code tells them apart by checking `error.type`. A connection that drops mid-stream sends no error event and needs separate handling.